Simulating a season of greenhouse temperatures is slow work, and the agronomy tool that asks Claude to do it has a recurring flaw: Claude writes the whole simulation as one long block of code, and the block runs out of time before it prints a result. The developer has been pasting "keep each step short" into prompts.

The code execution tool on the Claude API has a version that addresses this. On June 11, 2026, it gained `code_execution_20260521`, which states the 90-second per-cell execution time limit in the tool description. A cell is one piece of code that Claude submits to run. With the limit disclosed, Claude can budget long-running cells.

To adopt it, set the tool's `type` to `code_execution_20260521`. No beta header is required. The version discloses the limit, so each cell still has 90 seconds to finish.